Pagination applies to two of the thread endpoints in Claude Managed Agents (beta), so a client that reads per-subagent history from a multiagent session should be written to handle pages. One endpoint enumerates the session's threads at `GET /v1/sessions/{session_id}/threads`, under the name ListThreads. The other returns what has already happened in a given thread at `GET /v1/sessions/{session_id}/threads/{thread_id}/events`, under the name ListThreadEvents.